For Claude to discover an Agent Skill, the Skill must declare what it is called and what it is for. A Skill that handles PDFs can do so with a `name` line and a `description` line, with `---` above and below them:

```yaml
---
name: pdf-processing
description: Extract text and tables from PDF files, fill forms, merge documents. Use when working with PDF files or when the user mentions PDFs, forms, or document extraction.
---
```

The delimited block shown here is the Skill's YAML frontmatter.